**Checklist: which secret goes on which machine for self-hosted Claude Managed Agents**

Use this list when you provision hosts for self-hosted Claude Managed Agents, where the server, its database and the sandboxes run on your infrastructure. A deployment has three credentials, and the component that runs on a host decides which one the host receives.

**Hosts that run your applications**
- Provide the server API key, which authenticates their requests to your server.
- Leave out the inference credential. It authenticates the server's own model calls, and applications don't need it.

**Machines where people use the `ant` CLI against your server**
- Provide the server API key, the same credential that the applications hold.

**The machine with the admin CLI, `cma-server-admin`**
- Provide the server API key here too.
- Confirm that the machine runs Linux (x86-64 or Arm) or macOS on Apple silicon.
- Use this tool to create environments and their environment keys.

**Hosts that run `cma-server`**
- Provide the inference credential for model calls to your inference provider.

**Workers that poll the server**
- A worker is an `ant beta:worker` command or an SDK worker that runs the agent's shell and file tools in your sandboxes.
- Provide an environment key. One key authenticates one environment's work queue and that environment's sessions.
- Leave out the inference credential, which workers don't need.
- If you start a worker yourself, run it in a disposable container or VM that holds nothing you need to protect. The agent's `bash` tool is a real shell with the worker process's permissions and network access, and the worker doesn't isolate it.